# Classic Scopes in Zoom OAuth

A scope is a named permission that limits which parts of the Zoom API an app can reach. The OAuth skill of the partner-built Zoom plugin, published in Anthropic's knowledge-work-plugins GitHub repository, describes two scope types, and both are active. Classic scopes look like `meeting:write:admin`. The newer Granular scopes look like `meeting:write:meeting:admin`. This passage covers the Classic type.

A Classic scope is written in the pattern `{resource}:{action}:{level}`. Three examples show how the parts combine. `meeting:read` lets an app read the user's own meetings, `meeting:write:admin` lets it create or update meetings for all users on the account, and `recording:read:master` lets it read recordings across all sub-accounts.

The final part decides both how far the access reaches and who may approve it. When the level is omitted, as in `meeting:read`, the scope covers only the user's own data and any user can authorize it. The `:admin` level, as in `meeting:write:admin`, gives account-wide access, and an admin role is required to authorize it. The `:master` level, as in `user:master`, gives multi-account access, and only the account owner can authorize it.

The skill lists these common Classic scopes:

```
meeting:read               # View own meetings
meeting:write              # Create/edit own meetings
meeting:write:admin        # Manage all account meetings

user:read                  # View own profile
user:write:admin           # Manage account users

recording:read             # View own recordings
recording:write:admin      # Manage account recordings

webinar:read               # View own webinars
webinar:write:admin        # Manage account webinars

imchat:bot                 # Team Chat bot access
```

In this list, the read scopes without a suffix concern the user's own meetings, profile, recordings and webinars, while each `:admin` scope manages that resource for the account.